# Shutting the browser down in the right order

An invoice-collection agent uses Claude to work through supplier portals. Its cleanup code kills the browser immediately, and the developer worries that an action might still be underway at that moment.

The beta browser toolset in the Anthropic Python and TypeScript SDKs handles this through ordering. When your driver, a `BetaAbstractBrowserToolset20260801` subclass, overrides `close()`, call the parent's `close()` before anything else. That way no call is still using the browser when it goes away. Close your own backend afterward.

```python
def close(self) -> None:
    super().close()
    if not self.backend.closed:
        self.backend.close()
```

TypeScript follows the same sequence and awaits each step:

```typescript
override async close(): Promise<void> {
  await super.close();
  if (!this.backend.closed) {
    await this.backend.close();
  }
}
```

`backend` is your wrapper around a browser automation library such as Playwright. The `closed` check skips the shutdown when the backend has already been closed.